A request to Claude Fable 5.1 can succeed even though an edit to earlier history broke the preserved-thinking check, for example when `thinking.block_binding.prefix_mismatch_behavior` is left unset. The failing blocks then pass to the model unchanged, and you pay for them. With the beta header `thinking-binding-controls-2026-08-01`, the Claude API lists each thinking block following the edit in `input_transformations`, as in this entry of type `thinking_mismatch_allowed`, whose reason never varies:

```json
{"type": "thinking_mismatch_allowed", "path": "messages.7.content.0", "reason": "prefix_binding_mismatch"}
```